**"I already linked my Google account, so why can't the channel use it?"**

A recruiter linked her Google account to Claude on claude.ai months ago. Her hiring managers now want Claude to read the interview calendar in their shared channel, and she assumes that her link covers them.

It doesn't. A member's personal claude.ai connector and the Claude Tag Google connector are two separate things. Her own Google connector applies in one-to-one DMs with Claude. Claude can also use it in a channel, but only for her own tasks, and only after she allows it.

For the managers' requests, an admin adds the Claude Tag Google connector, which calls Google's HTTP APIs with Claude's own credential. It lets Claude read Drive, Calendar and Gmail content in any channel where it is on.